A hobbyist building live captions for his book club's Zoom meetings wrote the socket code by hand. It connects and receives data, then the connection closes. His code ignores every incoming message that isn't content.

One likely cause appears in the zoom-rtms skill of the partner-built Zoom Plugin (anthropics/knowledge-work-plugins repository). The skill says heartbeats, the keep-alive messages of Zoom Realtime Media Streams (RTMS), are mandatory. The client receives a message with `msg_type` 12 and must respond with `msg_type` 13. Failure to respond means the connection is closed.

RTMS uses two WebSockets, a signaling connection for control and a media connection for data, and the skill says both follow the same heartbeat pattern. He needs a handler on each connection that answers 12 with 13. The skill points to the heartbeat part of `references/connection.md` for more.